**Legacy `budget_tokens` thinking on Claude Sonnet 5.5**

`thinking={"type": "enabled", "budget_tokens": 1024}` is the older, manual-budget way to turn on extended thinking, the feature in which Claude reasons step by step before it answers. Claude Sonnet 5.5 (`claude-sonnet-5-5`) does not accept it. Passing it to `client.messages.create` in the Anthropic Python SDK produces a 400 error of type `invalid_request_error` instead of a response.

```python
import anthropic

client = anthropic.Anthropic()

# Fails with 400 invalid_request_error
client.messages.create(
    model="claude-sonnet-5-5",
    max_tokens=4000,
    thinking={"type": "enabled", "budget_tokens": 1024},
    messages=[{"role": "user", "content": "Explain quantum computing."}],
)
```